The thinking-validity conditions for compaction on demand, a beta Claude API feature that summarizes older turns on request, have a narrow audience. They apply when two things are both true: the application sends thinking blocks back on a Claude model with preserved thinking, and it either keeps recent turns or compacts in the background. An application missing either part can skip them.